**Decision guide: getting content out of Google Drive**

The Google Drive API v3 has three ways to retrieve what a file contains. This guide follows the endpoint reference in the google-drive-api skill, part of the google-drive plugin in anthropics/claude-tag-plugins.

*You want a file's binary content, synchronously.* Call `GET /files/{fileId}` with `?alt=media`. Without that addition the same endpoint returns only metadata. Its params are `fields`, `supportsAllDrives` and `acknowledgeAbuse`.

```
GET /files/{fileId}?alt=media
```

*You want a Google Workspace file in another format, synchronously.* Call `GET /files/{fileId}/export`. The `mimeType` param names the target format and is required, and the export has a maximum of 10 MB.

```
GET /files/{fileId}/export?mimeType=application/pdf
```

*You can poll for a result.* `POST /files/{fileId}/download` is the newer route, built as a long-running operation. It responds with an `Operation` that the caller polls. One endpoint handles both cases above, blobs and exports of Workspace files, and its params are `mimeType` and `revisionId`.

*Both a synchronous route and the long-running route would work.* For synchronous downloads the skill's reference says to prefer `?alt=media` or `export`.

*The file is in a shared drive.* Add `supportsAllDrives=true` to the get or download call; update, copy and delete accept it as well. Leave it off an export, because `files.export` does not take the parameter.